`tunnel.domain` and the Secret for your own certificate authority (CA) are two inputs that the setup component of a Claude Enterprise MCP tunnel stack can't check against the tunnel. On Argo CD with your own CA, suppose either one changes and setup then runs. The running pods can receive a certificate that the tunnel doesn't trust. For this reason, set `setup.skip: true` in the chart values after the first sync, sync again, and leave it at `true` for ordinary syncs.